**Dividing the work between Anthropic and the application**

Claude Managed Agents runs an agent's loop and sandbox on Anthropic's side. The Claude Cookbook's end-to-end fraud-review agent, written in Python, shows how such an agent can use a MongoDB Atlas cluster it cannot reach directly.

The agent reviews flagged transactions. Each recommendation is grounded in retrieval signals from MongoDB (vector, full-text, hybrid and graph), which reach the agent as host-side custom tools, the arrangement the cookbook calls Path A. On risky cases the agent pauses for a human. Decisions, along with an append-only audit trail, are written back to the same cluster that supplied the evidence.

The data path lives in the developer's own notebook process. When the agent invokes a tool declared with `type: "custom"`, the session pauses, the notebook executes the matching handler using `pymongo`, and the JSON result is sent back to the session. All database access therefore happens on the host. The `MONGO_URI` connection string and the embedding key stay in the notebook and never enter the agent or its sandbox.

A human reviewer may answer much later than a database handler does, and the wait holds up because it is durable. Through `requires_action`, the session sits idle on the server until the application responds. How the application listens is a separate choice: the notebook's simple streaming loop is meant for development, and a production deployment should drive the session from a durable backend using the webhook pattern.